"Too little detail on one side, too much plumbing on the other," says the only infrastructure engineer at a company that makes fleet-maintenance software. The built-in Claude Code view in the Claude Console doesn't answer her managers' questions, and she has no time for a telemetry project.

The Claude Code Analytics API sits between those options. It provides more detail than the basic Analytics dashboard in the Claude Console (`platform.claude.com/spending/claude-code`), without the complexity of the OpenTelemetry integration. It gives programmatic access to daily aggregated usage metrics for Claude Code users, which an organization can use to build custom dashboards.

She requests `/v1/organizations/usage_report/claude_code` once per date, stores the records and charts them herself. The API is available on the Claude API and needs Admin API credentials. On Claude Platform on AWS, the Console's **Usage** page shows Claude Code usage instead.